A pipeline can pick up AWS credentials for an account other than the one its Terraform configuration was written for. The Anthropic Terraform provider catches that mismatch on both Claude Platform on AWS and Claude Managed Agents on Amazon Bedrock: it stops when the credentials don't belong to the expected account. You declare the expected account, for instance `"123456789012"`, in `aws_account_id`. Blocks with `platform = "aws"` and blocks with `platform = "bedrock"` both have to include it.